**Which 1Password accounts and vaults work with Claude Duet?**

The 1Password connector for Claude Duet works with US 1Password Individual and Family accounts, on 1Password.com. Within those accounts, it works with logins kept in your Personal or Private vault. Two things are therefore worth checking before you connect it: whether your account is a US Individual or Family account, and whether the login you want Claude Duet to request is saved in your Personal or Private vault. Even with a supported account and vault, some sites aren't supported.